Two developers on Graham's team work very differently. One merges a dozen tiny fixes a week, and the other lands a single large feature. In the Claude Code charts that Graham reviews as an Admin on Claude for Enterprise, counting pull requests makes the second developer look nearly idle.

The Claude Code analytics dashboard at claude.ai/analytics/claude-code can count by size instead. Selecting the **Lines of code** view makes a chart count lines of code in place of PRs. The view is offered on two charts: "PRs with Claude Code" and "Leaderboard". Graham switches the Leaderboard to **Lines of code** to see contributors measured by lines. These charts appear when contribution metrics are enabled, a feature that is in public beta on Claude for Teams and Claude for Enterprise plans and requires a connected GitHub organization.